Slightly higher latency in exchange for 4x the context length of `voyage-2` is the trade-off that the Claude Cookbooks embeddings guide attaches to Voyage AI's code-oriented embedding model. The longer context is said to give more flexible usage. On code retrieval the guide's claim is 17% better than alternatives, and it adds that the model is state of the art on general-purpose corpora too. The model in question is `voyage-code-2`.